**Our Inference hooks failure handling is "Block the request", so if I turn on Check files before we update our server, files just get blocked until we're ready, right?**

No, expect the opposite. With file checks (beta) on, Inference hooks in Claude Enterprise send your AI security server a file frame, the verdict request for a file. The protocol tells servers to allow any frame type they don't recognize, so a server that hasn't been updated for file frames normally replies `allow`.

**Failure handling** decides what happens when the server is unreachable or too slow, and such a server is answering. It lets every file through whichever setting you chose. Add your file frame rules to the server first, and turn on **Check files** afterward.